**New to the Anthropic Python SDK. Could someone show a complete first request that lets Claude look at and fix a file?**

Create a client, then call the Messages API with the text editor tool, Anthropic's tool for viewing and editing files, listed in `tools`. This Python example uses `claude-opus-5-6`:

```python
import anthropic

client = anthropic.Anthropic()

response = client.messages.create(
    model="claude-opus-5-6",
    max_tokens=1024,
    tools=[
        {
            "type": "text_editor_20250728",
            "name": "str_replace_based_edit_tool",
            "max_characters": 10000,
        }
    ],
    messages=[
        {
            "role": "user",
            "content": "There's a syntax error in my primes.py file. Can you help me fix it?",
        }
    ],
)

print(response)
```

`max_characters` is optional and needs `text_editor_20250728` or later. This call only opens the exchange. When the response holds a `tool_use` block with a command such as `view`, your application runs it against `primes.py` and returns the result.